**I figured every Claude API endpoint shares one request size cap. I'm planning uploads and batch jobs, so is that true?**

It isn't. On the first-party Claude API, the maximum depends on the endpoint type:

| Endpoint type | Largest request |
| --- | --- |
| Files API | 500 MB |
| Batch API | 256 MB |
| Messages API | 128 MB |
| Token Counting API | 128 MB |

Your uploads therefore have up to 500 MB, and a batch request up to 256 MB. Going over the cap produces a 413 `request_too_large` error. On the first-party API, that rejection is issued by Cloudflare, so the oversized request never gets to the API servers. These figures are for the first-party Claude API; for other platforms, check the API overview.